**When one Claude Code plugin needs another**

Sometimes a plugin only makes sense alongside a second plugin, and that second plugin may even be published in someone else's catalog. Claude Code covers the case in `marketplace.json`, the file that lists a marketplace's plugins: the owner states the requirement on the plugin's own entry. Where the requirement names a range of acceptable versions, the range is matched against git tags written as `<plugin>--v<version>`. This feature is called plugin dependencies, and it works across marketplaces as well as within one.